Tomasz runs the data side of a regional football league. His prompt for turning coaches' questions into database queries already works, and he wants it to work better. So far he has only been rewording the instructions.

Few-shot learning is the next step in the Claude Cookbook guide "Text to SQL with Claude" (September 23, 2024), which uses Python, the Claude API and `claude-sonnet-5-5`. The term means including concrete examples of input-output pairs in the prompt. According to the guide, a basic prompt with instructions, schema and question works, but examples make it more effective because they help the model understand the task better. For Text to SQL, the input is a plain-language question and the output is its SQL, as in this pair from the guide:

```
User: Who is the oldest employee?
SQL: SELECT name, age FROM employees ORDER BY age DESC LIMIT 1;
```

Tomasz writes similar pairs about players and fixtures and adds them to his prompt.